While reviewing his organization's plugins in Claude Enterprise, an administrator at a publishing house sees several catalog plugins labeled **Not scanned** on the **Inventory** tab. He assumes something broke and starts drafting a support ticket. He also assumes the MCP servers his editors use were checked.

Neither assumption holds. Skill and plugin security scanning, the Enterprise plan feature that checks what an organization adds for signs of misuse, doesn't cover plugins from Anthropic and partner catalogs. While scanning is on, the **Inventory** tab in **Organization settings** marks those plugins **Not scanned**, so the label is expected and no ticket is needed.

MCP servers aren't scanned either. What the organization's scan does cover is each new version of members' own uploads and edits, skills members save with Claude, skills and plugins added to the organization's library, and plugins synced from a repository.